**Question:** Connectors: in scope for file checks, yes or no?

**Answer:** Partly, depending on who moves the content and how it's stored. File checks, which are in beta for Claude Enterprise and let your AI security server allow or deny claude.ai uploads, treat connector content like this:

- **Covered:** a file that the member attaches from a connector and that is stored as a file, such as an image.
- **Not checked, or not always checked:** files that Claude fetches or sends through a connector.
- **Not checked, or not always checked:** text that syncs from a connected source, for example Google Drive.